Creating breakout rooms from a backend calls for the `meeting:write` scope, the Zoom plugin for Claude says in its breakout room guide. Its example describes each room as an object with a `name` and a `participants` list of email addresses, collects them in a `rooms` array, and authenticates with an `Authorization: Bearer` access token header. The Zoom REST API address that the example POSTs to is `https://api.zoom.us/v2/meetings/${meetingId}/batch_registrants`.

```javascript
// Create breakout rooms (requires meeting:write scope)
await axios.post(
  `https://api.zoom.us/v2/meetings/${meetingId}/batch_registrants`,
  { rooms: [{ name: 'Room 1', participants: ['user1@example.com'] }] },
  { headers: { 'Authorization': `Bearer ${accessToken}` } }
);
```